**I have a JSON schema and need Claude API responses to match it. I was going to list the keys in my prompt and start the reply with `{`. Is that still the way to go?**

For that case, no. When the JSON you want from Claude has to follow a schema, the recommended tool on Claude Platform is the structured outputs feature, on models that support it. It takes the place of prompting techniques such as describing the format in the prompt or prefilling (writing the first characters of the `Assistant` turn yourself).

The `{` half of your plan also depends on the model: prefilling is not supported on Claude 4.6 and later models or on Claude Mythos Preview. Save the prompt-based techniques for cases where you need more flexibility than a schema allows.